# Questions teams ask before adopting MCP Events

MCP Events is the Model Context Protocol (MCP) extension that lets a client subscribe to events in upstream systems so that an agent can react to them.

**If SEP-3415 is Final, is the extension out of Beta?**
No. The two statuses are separate: the proposal, SEP-3415, is Final, while the MCP Events extension itself is in Beta.

**Where is the specification, and who looks after it?**
The complete specification is in the GitHub repository `modelcontextprotocol/ext-events`. Maintenance belongs to the Tasks and Events Working Group.

**Our client launches a slow job and wants to know the outcome. Is that an event?**
Use MCP Tasks for that. When a client is waiting on the result of a long-running operation that it started itself, Tasks is the right mechanism and Events is not.

**Must a server implement all three delivery modes?**
It doesn't have to. Poll, push and webhook are all optional individually, and each event type lists whichever non-empty subset the server supports.

**An event type lists several modes. Which one will the SDK use?**
The client SDK picks one that it can use. Typically webhook comes first if the client has a callback endpoint, push comes second and poll comes last.

**Can we insist on a different mode?**
Yes. A client can override the SDK's choice per subscription, using another mode that the event type lists.

**How does a webhook subscription work?**
The client calls `events/subscribe` and registers an `https` callback URL. The server POSTs signed events to it under a renewable TTL (time to live). This fits remote servers and clients that can't hold a connection.